Switching Claude Tag off does nothing to halt the automatic removal of inactive Slack sessions once an organization has saved a retention period. The first deletions may come less than an hour after saving, and the process may run as many as 30 more days. This timing belongs to the **Retention period for Claude Tag sessions** setting, found on the Enterprise plan under **Organization settings > Data and privacy**.